`id`, `size_bytes` and `expires_at` are fields on the object that a Claude Files API upload returns in TypeScript. `id` is the file ID, which later goes into a Messages API content block as `file_id`. `size_bytes` gives the size in bytes, and `expires_at` says when the file expires, or is `null` for a file with no expiry when no beta header is sent.

```typescript
const uploaded = await client.files.upload({
  file: await toFile(fs.createReadStream("report.pdf"), undefined, {
    type: "application/pdf",
  }),
});

console.log(`File ID: ${uploaded.id}`);
console.log(`Size: ${uploaded.size_bytes} bytes`);
```